**Briefing: rates and macro tools in the LSEG Financial Analytics Plugin**

*Scope.* This briefing covers the tools on LSEG's LFA MCP Server that bear on interest rates, from economic indicators down to the rate risk of a single bond.

*Economic backdrop.* `qa_macroeconomic` is a database of macroeconomic indicators in the Quantitative Analytics category (`~~qa`). A user finds an indicator by its mnemonic or description and can take the latest value or a time series. The same category holds `qa_historical_equity_price`, which supplies OHLCV (open, high, low, close, volume) history, total returns and beta for equities.

*Government curve.* `interest_rate_curve` operates in two phases. The available curves are listed first, and curve points are calculated second, producing par and zero rates, discount factors and forward rates.

*Swap market.* `ir_swap` follows a similar two-phase pattern. Templates are listed by currency or index, and swaps are then priced at specified tenors. Outputs are par rates, DV01 (value change per basis point) and NPV (net present value).

*Bond-level risk.* The Fixed Income Analytics (YieldBook) category, `~~yieldbook`, contains four tools. `yieldbook_bond_reference` describes the bond through its security type, sector, ratings, coupon, maturity and issuer. `yieldbook_cashflow` projects future coupon and principal payments. `yieldbook_scenario` recalculates price and yield under parallel rate shifts, and `fixed_income_risk_analytics` reports OAS (option-adjusted spread), effective duration, key rate durations and convexity.